# Review checklist: what to inspect around an isolated Claude Code session

What you need to inspect depends on where the Claude Code session runs and who operates that environment.

## Sandbox runtime

The `@anthropic-ai/sandbox-runtime` package, a beta research preview, wraps the whole Claude Code process in operating system isolation and is launched with `srt claude`. Once an unattended run finishes:

- [ ] Go through every path you kept writable.
- [ ] On Linux and WSL2, also go through anything the session created. On those platforms the runtime builds its deny list once at launch, so later creations, such as the results of `git init` or `git clone`, are not covered.

## Container hosted by a managed service

Several managed sandbox and remote execution services can host a Claude Code container. Treat it like a container you run yourself:

- [ ] Confirm what is mounted writable.
- [ ] List the credentials and tokens reachable inside it.
- [ ] Read what the network egress policy permits.

## Cloud session

Determine first which environment the session uses.

- **Default:** shell commands and file edits execute in an isolated VM managed by Anthropic. A network proxy applies a default allowlist, while a separate proxy retains your GitHub token outside the sandbox and hands scoped repository credentials to the session.
- **Self-hosted environment:** your organization provisions the infrastructure and routes sessions to it. Your deployment is then responsible for three items:
  - [ ] isolation
  - [ ] egress control
  - [ ] git credentials